**Preserving a computer's MCP allowlist when using the Enterprise Admin Console**

A computer whose managed settings already allow certain MCP servers loses that list when the Enterprise Admin Console's **Claude Code** page supplies its own, since Claude Code uses the console's version in its place. To carry the existing entries over, copy them into the console JSON. Two details matter while copying. A wildcard `{ "serverUrl": "*" }` would open every remote server, so don't add it. Local servers that were identified by `serverName` need rewriting as `serverCommand` entries, because names stop matching local servers as soon as one command entry is present. The setting involved on both sides is `allowedMcpServers`.